**Q: Besides the lesson and key stage lookups, which tools does the Oak connector give Claude?**

The Oak National Academy connector for Claude lists its tools by name in the Claude marketplace. Apart from the lesson, key stage, programme, keyword and graph tools, there are seven:

- `browse-curriculum`
- `explore-topic`
- `fetch`
- `download-asset`
- `get-curriculum-model`
- `get-changelog`
- `get-changelog-latest`

Two of these are changelog tools, `get-changelog` and `get-changelog-latest`. All seven are part of the connector that brings Oak's free, sequenced resources for England's national curriculum into conversations with Claude.